Days or weeks of a researcher's time can go to regulatory submissions, clinical trial reports and quality validations, all of them essential steps in getting a treatment to market. Automating this manually intensive work, while keeping guardrails, data traceability and highlighted calls to action that ask human experts to add context and review, is the job of the Claude-based agents from Bluenote, as Anthropic's customer case study describes them.